To find out which versions a given skill has on Claude Platform, call the Skills API with a `GET` request on the skill's `versions` path. The skill ID fills the `{id}` placeholder, and no version is named:

```
GET /v1/skills/{id}/versions
```

This endpoint is List Versions. It covers the versions of a single skill, in contrast to List Skills (`GET /v1/skills`), which lists the skills themselves.